**Claude is in the middle of several file lookups while an async job runs, and a non-urgent user note just came in. Attach it to the next batch of tool results?**

Keep it back for now. With async tools on the Claude API, Anthropic recommends a piece of text that tells Claude to handle an unanswered user message, and that text goes at the end of your answer to a `wait` call. While Claude is calling other tools, there's no wait call to answer, so the text has nowhere to go, and Claude's reply often doesn't reach your application.

If the message can wait, as this one can, store it until Claude calls only `wait` or ends its turn, and send it then.